**`phone:read:list_devices`**

`phone:read:list_devices` is a Zoom Phone granular OAuth scope that serves two API endpoints: List devices and List Smartphones. The Zoom plugin in Anthropic's knowledge-work-plugins repository records this in its OAuth reference file `granular-scopes.md`, under Phone Devices. Both endpoints are shown with the same pair of full scope strings, one ending in `:admin` and one ending in `:master`.

```
phone:read:list_devices:admin
phone:read:list_devices:master
```